Ibrahim runs releases for a web shop and wrote a Claude Code plugin command that ships code to whichever target a developer types. He worries about what happens when someone enters a typo or a target that does not exist.

The command-development skill's examples (plugin-dev plugin, anthropics/claude-plugins-official) call it risky to use an argument without validation, as in this line, where `$1` is the first argument:

```markdown
Deploy to $1 environment
```

They give a better form that checks the value through bash execution first and deploys only if it is valid:

```markdown
Validate: !`echo "$1" | grep -E "^(dev|staging|prod)$" || echo "INVALID"`
Deploy to $1 environment (if valid)
```

The regular expression accepts exactly `dev`, `staging` or `prod`; anything else prints "INVALID". Ibrahim adopts this version so that deployment depends on the check passing.